**My field moves fast and the interesting results show up long before journals publish them. Can Claude look at those early manuscripts?**

It can, through the bioRxiv / medRxiv connector in Claude for Life Sciences. The connector gives Claude access to the bioRxiv and medRxiv preprint servers, so you can search, retrieve and analyze scientific manuscripts in the biological and health sciences before their formal journal publication. Keep one caveat in view when you use the results: preprints are not peer-reviewed. A finding that Claude retrieves through this connector comes from a manuscript that has not passed peer review.